Common use cases for the legacy Usage and Cost API, supported for Claude Console organizations, number five. Daily usage reports track token consumption trends. Cost attribution allocates expenses by workspace for chargebacks. Cache efficiency work measures and optimizes prompt caching. Budget monitoring sets up alerts for spending thresholds, and CSV export generates reports for finance teams. Detailed implementations are in the Claude Cookbook at platform.claude.com/cookbook. The Usage and Cost Analytics API (beta) reports usage and cost with more grouping and filtering dimensions.